**Where to review, share, archive, or delete a cloud session**

Four housekeeping jobs come up once Claude Code has been working in the cloud: reviewing changes, sharing a session with teammates, archiving finished work, and deleting a session. All four start from the same place. Open claude.ai/code in a browser and look at the sidebar, where cloud sessions appear. You need a plan that offers cloud sessions, which means Pro, Max, Ultra, Team, or an Enterprise seat that includes Claude Code.